# Worked example: from all skills to two, in Python and TypeScript

A developer is building a document assistant on the Claude Agent SDK. The repository has several Agent Skills (capabilities packaged as `SKILL.md` files) under `.claude/skills/`, including directories named `pdf` and `docx`.

**First pass: open everything.** To see how Claude uses the skills, the developer enables all discovered ones and pre-approves Read, Write and Bash, which skills commonly need. The Python options are passed to `query` inside an async function:

```python
options = ClaudeAgentOptions(
    cwd=os.getcwd(),
    setting_sources=["user", "project"],
    skills="all",
    allowed_tools=["Read", "Write", "Bash"],
)

async for message in query(
    prompt="Help me process this PDF document", options=options
):
    print(message)
```

A teammate writes the TypeScript equivalent, where the option names are camelCase:

```typescript
import { query } from "@anthropic-ai/claude-agent-sdk";

for await (const message of query({
  prompt: "Help me process this PDF document",
  options: {
    cwd: process.cwd(),
    settingSources: ["user", "project"],
    skills: "all",
    allowedTools: ["Read", "Write", "Bash"]
  }
})) {
  console.log(message);
}
```

Both programs take `cwd` from the running process. Either one has to be started within a project whose `.claude/skills/` directory is in the current directory or in a parent no higher than the repository root.

**Second pass: keep only what the assistant needs.** The assistant works with two file types, so the developer swaps `"all"` for a list of exact names. Reduced to that one option, the Python form is:

```python
options = ClaudeAgentOptions(skills=["pdf", "docx"])
```

The TypeScript form is:

```typescript
const options = { skills: ["pdf", "docx"] };
```

Claude can now invoke `pdf` and `docx` in the main conversation and no other skill. The files of the unlisted skills stay on disk, where Read and Bash can still reach them.